**Multiple repositories in Claude's GitHub integration**

Claude's GitHub integration accepts more than one repository in a single project or a single chat. Adding several gives Claude comprehensive context for development tasks. One limit applies: the repositories have to fit within Claude's context window, which is the amount of content Claude can take in at once.